# Code review: a proposed project CLAUDE.md for Claude Code

CLAUDE.md is the persistent context that Claude Code loads every session. A teammate submitted this version:

```markdown
- Use pnpm, not npm.
- Never edit .env.
- Format files after every edit.
- Follow our API conventions.

## API style guide
(the complete guide, pasted in full)
```

**"Use pnpm, not npm."** Keep it. Note that CLAUDE.md files at the personal, project, and organization levels all apply together. If a personal CLAUDE.md says to use npm, the instructions conflict and Claude may follow either one, so check the files for consistency.

**"Never edit .env."** As a prompt instruction, this is a request and carries no guarantee, and the same would be true inside a skill. A rule that must hold every time belongs in a hook, an action that runs at a lifecycle event. A `PreToolUse` hook that blocks the edit enforces it. Hooks from all levels apply too, although certain settings disable some hooks.

**"Format files after every edit."** Move this to a hook as well. It should happen the same way each time and needs no thinking from Claude, which puts it in the same group as linting, logging, and rejecting `rm -rf /`.

**The pasted style guide.** A CLAUDE.md file that loads at session start costs context on every request, as does the active output style unless it is the Default style, which loads nothing. Use the CLAUDE.md + Skills pattern: keep the always-on line "Follow our API conventions" here, and put the full guide in a skill that loads on demand.